The Google Slides plugin is a listing in the Claude marketplace that links a user's Google Slides to Claude. Once it is connected, Claude can read the user's presentations, edit them, and add slides to them. The marketplace tagline for the plugin reads "Read, edit, and add slides to your presentations," and the listing offers an "Add to Claude" button for setting it up.